The Strand AI connector for Claude, which predicts spatial proteomics from H&E histology slides, carries two conditions of use. First, slides must be de-identified. Second, use is limited to research, and Strand AI's listing puts it this way: "Research use only. Not for clinical or diagnostic procedures."